**Running through a pre-flight check before my first call to the Claude Tag Bundles endpoints. What has to be in place?**

Three things, on top of being a Claude Enterprise organization, since the Claude Tag API is a beta limited to those. First come the general Claude Tag API prerequisites. Second is an Enterprise Admin API key in `ANTHROPIC_API_KEY`, carrying `read:claude_tag` to read and `write:claude_tag` to make changes. Third is a Slack channel or workspace that is already set up.

Check that last item carefully. A channel or workspace has an ID in the API only if it is set up, and attaching a Bundle (a named set of access, such as connectors and repositories) never does the setup for a channel.